"We use Claude through AWS" doesn't yet tell a Go developer which package to import, because the Anthropic Go SDK supports two platforms there. One is Amazon Bedrock, and the other is Claude Platform on AWS, whose support is available in beta. A team on Claude Platform on AWS imports the path that ends in `/v2/aws`. A team on Amazon Bedrock imports the path that ends in `/v2/bedrock`.

```go
// Claude Platform on AWS, beta
import anthropicaws "github.com/anthropics/anthropic-sdk-go/v2/aws"

// Amazon Bedrock
import "github.com/anthropics/anthropic-sdk-go/v2/bedrock"
```